# Decision guide: how to continue a Claude API turn that uses server tools

Server tools, such as web search and web fetch, are run by Anthropic, and their calls appear as `server_tool_use` blocks. Client tools are run by your code, and their calls appear as `tool_use` blocks. A `server_tool_use` block with no result can show up under two stop reasons, and each one is continued differently. The table covers tools that Claude calls directly.

| What came back | What to send next |
|---|---|
| `stop_reason` is `tool_use`, with a client call and an unfinished server call | The response, then a new user message of client `tool_result` blocks |
| `stop_reason` is `tool_use`, with client calls only | The same thing: the response, then the `tool_result` message |
| `stop_reason` is `pause_turn` | The assistant content as-is, with no `tool_result` message |
| Only server calls, with their result blocks present | No tool results are needed from you |

The deciding question is whether a client `tool_use` block is waiting on you. If one is, the stop reason is `tool_use` and is never `pause_turn`. A paused response may end with a server call that has not run, but no client call is ever left outstanding in it.

The first two rows share one code path, so a handler written for mixed turns also covers client-only turns. A server-only turn normally has its results already; when it returns suspended, for example with `pause_turn`, re-send it unchanged.

After either a pause or a mixed turn, the API runs the pending server tool at the start of your next request. Include the same tools in that request. A request that enables Resumable Messages (beta) continues a `pause_turn` response with its resumption token.